# Tool reference: storefront-mcp-server

storefront-mcp-server, the reference MCP server that the hosted shopping agent calls in the `anthropics/commerce-agents` repository, serves 13 tools. Nine are reads and four are writes. Several of them involve provenance, a record that some reads add to and that the cart writes are gated on.

| Tool | Kind | Notes |
|---|---|---|
| `search_products` | read | records provenance |
| `get_product_details` | read | records provenance |
| `get_cart` | read | |
| `add_to_cart` | write | provenance-gated and capped |
| `update_cart_item` | write | provenance or cart membership; capped |
| `remove_from_cart` | write | provenance or cart membership |
| `get_preferences` | read | profile plus injected memory facts |
| `save_memory` | write | validated and filtered |
| `recall_memories` | read | |
| `get_orders` | read | order items count as provenance |
| `get_order_status` | read | |
| `search_policies` | read | |
| `get_fulfillment_options` | read | |

**Sources of provenance.** Three reads contribute. `search_products` and `get_product_details` record it, and the items in orders returned by `get_orders` count toward it as well.

**Cart writes.** The three cart-changing tools differ in their gates. Adding an item needs provenance and is subject to a cap. Updating an item is also capped, but accepts either provenance or the item's membership in the cart. Removing an item accepts either condition too, and is the one cart write not listed as capped.

**Memory and profile.** `save_memory` is the only write outside the cart, and what it writes is validated and filtered. `recall_memories` is a read, while `get_preferences` returns the customer's profile together with injected memory facts.